A freelance developer named Tunde has been hired to extend Claude Code for a design agency. The brief asks for several things at once: a typed shortcut for a routine job, a specialized helper, and a link to an outside service. He wants to know whether one toolkit covers all of them before he quotes a price.

The Plugin Developer Toolkit (plugin-dev), listed in the claude.com plugin marketplace, features 7 specialized skills for building Claude Code plugins. Together they cover:

- hook development
- MCP server integration
- plugin structure and settings
- slash command creation
- agent development
- skill authoring

Tunde's shortcut falls under slash command creation, the helper under agent development, and the outside link under MCP server integration. Asking a question such as "how do I set up an MCP server?" loads the matching skill automatically.